**Project scope of the search**

Claude's search of other chats and tasks in Claude Desktop on third-party (3P) follows project boundaries. In a project, it finds only that project's chats and tasks. Outside a project, it finds only those that are in no project. Three kinds of session are excluded in both directions: scheduled runs, project chats (where Claude starts a thread for each piece of work), and their threads. Claude can't search from these sessions, and the search doesn't find them.